**Prompt or refusal for a dangerous `rm` in Claude Code**

When Claude attempts a removal aimed at a critical path, such as `~` or `/mnt`, Claude Code's default response depends on the permission mode. If you want to see the command and approve it yourself, you get that in Manual mode, whose config value is `default`, and in `acceptEdits`. If the command should be refused with no question asked, as in locked-down CI and scripts, the mode with that default is `dontAsk`. Some permission modes let an ask rule or a `PermissionRequest` hook override these outcomes.